The monthly spreadsheet for a construction-estimate tool multiplied all tokens by the price of the agent's own model, `claude-sonnet-5-6`, and came out wrong. The agent consults `claude-opus-5-6` on tricky bids, and the developer had also been hunting for a cache option for those calls.

Claude Managed Agents (beta) bills each advisor consultation at the advisor model's rates. The advisor is the model that the primary thread asks for guidance mid-turn, and each consultation runs in its own thread. Those tokens are reported in the advisor thread's usage and are also included in the session's totals. The spreadsheet should price the advisor thread's tokens at Claude Opus 5.6 rates and avoid adding them to the session total a second time. The cache hunt can end: advisor-side prompt caching is automatic, and the `advisor` member has no `caching` field, only `type` and `model`.